**A Claude API user profile shows the cyber program as "active". So at least one of its access tiers must be on, right?**

Not necessarily. In a response from the beta Create User Profile endpoint (`POST /v1/user_profiles`), `programs` has a `cyber` entry for the Cyber Verification Program, with `requirements`, `status` and `tiers`, and an `efs` entry for Enterprise Frontier Safeguards. Anthropic's example shows `cyber.status` as `active` while tiers `a` (Specialized Access), `b` (Red Team Access) and `c` (Defense Access) are all `inactive`, `requirements` is `null`, and `efs` is `null`. The status also reads `active` when the profile only has the program's access to earlier models, which is not a tier. Read the tier you need. `programs` appears when no user-profiles beta header is sent.